Skill scanning in Claude Desktop on third-party (3P) checks new versions of user-added skills and plugins for malicious content, and it leaves the user's earlier version in use until the new one passes. That rule covers both skills and plugins in Claude Desktop 20.12914.0 or later. Before 20.12914.0 it holds for plugins only, and the earlier version of a skill goes out of use the moment the user saves the new one.